The `/pre-meeting` skill in Anthropic's Claude for Financial Advisors plugin frames the choice of which portfolio to analyze as a trade-off. A portfolio saved earlier on the analytics platform (for example BlackRock Advisor Center) is a point-in-time artifact that answers how the portfolio looked then. Today's holdings answer how it looks now. When Claude asks the advisor to choose between them, it gives this trade-off in one line placed before the options.